**Q: My worry with caching a growing Claude conversation: turn 8 makes the prompt different from turn 7, so I figured each request starts from nothing. True?**

No. Claude API prompt caching is a prefix match, and appending a turn leaves the earlier bytes untouched. Earlier `cache_control` breakpoints (the markers that end a cacheable prefix) remain valid read points, so the turn 8 request can read what was cached through turn 7. Hits accrue incrementally as the conversation grows.

The pattern is to mark the last content block of the most recently appended turn:

```json
messages[-1].content[-1].cache_control = {"type": "ephemeral"}
```

What breaks this is changing something earlier in the prompt. A byte difference at position N invalidates all breakpoints at positions >= N.